**Q: Before Cowork got a built-in browser, Claude had to go through my own browser to use the web, right?**

Yes. Until Anthropic announced the built-in browser on August 26, 2026, letting Claude use the web in Claude Cowork meant giving it access to your own browser through the Claude in Chrome extension. Anthropic said that this is still the right choice when the work is on a page you already have open. Its reasoning for adding a second option was that "a lot of web tasks don't need your browser, just a browser." The built-in browser gives Claude one of its own inside the Claude desktop app, separate from yours.